**`WebFetch` permission rules and the Artifact tool**

Plain `WebFetch` deny and ask rules in Claude Code stopped applying to Artifact tool reads and updates in version 2.1.268. A setup that relied on such a rule to block those operations, or to gate them behind a prompt, needs a different rule from that release onward. Either an `Artifact` rule or a domain-scoped `WebFetch` rule does the job:

```
Artifact
WebFetch(domain:claude.ai)
```